**Questions and Answers: Underwriting with BiggerPockets in Claude**

*What is the BiggerPockets plugin?*
It is a Claude marketplace plugin for real estate investment analysis. With it, users can underwrite deals, which means working through a deal's numbers, and search BiggerPockets' investing library from within Claude.

*Which figures do its deal calculators report?*
They return six headline numbers: total cash needed, maximum allowable offer, NOI (net operating income), cash-on-cash ROI (return on investment), cap rate (capitalization rate), and monthly cash flow. Running the calculators requires BiggerPockets Pro or an active free Pro trial.

*Can it show results over a longer period?*
Yes. Multi-year projections are available as an option, and they show how a deal pencils out over a 30-year hold.

*How many tools does the plugin provide, and what are they called?*
There are nine:

- `brrrr_calculator`
- `flip_calculator`
- `health_check`
- `mortgage_calculator`
- `rehab_estimator_calculator`
- `rental_calculator`
- `search`
- `seventy_percent_rule_calculator`
- `wholesale_calculator`

*How do those tools divide up?*
Seven of the nine names end in `_calculator` and belong to the deal-analysis side of the plugin. The two exceptions are `search` and `health_check`.